Two sisters compare phones over dinner. Priya, an event planner with her own Max subscription, starts Claude on tasks from her phone while she walks through venues. Anjali, an analyst whose employer has an Enterprise plan, can't find the same option on her phone or in her web browser.

The difference comes from how Claude Cowork is offered on the web and in Claude Mobile. There, Cowork is available on Pro, Max, Ultra, and Team plans, and on Team it is in beta. Enterprise plans get it on web and mobile only when an owner of the organization enables it. Priya's Max plan qualifies as it is. Anjali needs to ask an owner of her Enterprise organization to enable Cowork for the web and Claude Mobile.